Priya runs platform engineering at a logistics company and is about to give forty developers Claude Code through Amazon Bedrock. During her pilot, nobody named an exact model. They typed short names like `sonnet` and `opus` and took whatever came back.

Those short names are model aliases. Left unpinned, each alias resolves to Claude Code's built-in default for Amazon Bedrock. That default can trail the newest release, and Priya's AWS account may not have access to it yet. For any deployment to multiple users, she should pin model versions, which means tying each alias to a specific Amazon Bedrock model ID through the `ANTHROPIC_DEFAULT_*_MODEL` environment variables:

```bash
export ANTHROPIC_DEFAULT_OPUS_MODEL='us.anthropic.claude-opus-4-8'
export ANTHROPIC_DEFAULT_SONNET_MODEL='us.anthropic.claude-sonnet-4-6'
```

With those set, `opus` and `sonnet` lead to the versions Priya chose, and she decides when her developers move on to a newer model.